The owner of an online music school wants lessons to take place on the school's own website. Students should log in, see their teacher on video on that page, and stay outside the Zoom client throughout.

According to the Zoom Apps SDK skill in the partner-built Zoom plugin, published in Anthropic's knowledge-work-plugins GitHub repository, the Zoom Meeting SDK is the choice here. It is meant for embedding the Zoom meeting experience in a developer's own app, outside the Zoom client.

Two responsibilities come with that choice. The developer's website or desktop app hosts the meeting UI, so the school's site is where the meeting interface appears. The developer also handles signature generation server-side, so the school's project needs a server component for that job. Zoom Apps would not fit this goal, because those are web apps that run inside the Zoom client.